**Two precautions when creating managed settings to block preview scripts**

Windows users of the Claude desktop app lose their WSL sessions once an administrator creates a managed settings file, and the sessions return only after the administrator allows them. A second precaution applies to any desktop app computer that gets no other Claude Code managed settings: the newly created settings should include `"parentSettingsBehavior": "merge"`. Both points come up when rolling out the managed-only key that blocks scripts in HTML files from SSH and WSL sessions, `disableRemotePreviewScripts`.